**Q: Weird one: we switched our Enterprise Frontier Safeguards workspace to a new S3 bucket, and now both buckets are getting objects. Is something broken?**

That can happen during a normal move. A bucket change in Enterprise Frontier Safeguards (EFS, in beta) doesn't take effect immediately, and new Sealed Safety Data can keep reaching the old Amazon S3 bucket for a while, even once objects are showing up in the new one. Activity in the new bucket therefore isn't proof that the move has finished.

Leave the old bucket and Anthropic's access to it in place, since removing either early can lose new data. Keep both until everything in the old bucket is past the retention period and it's no longer listed under **Storage destinations**.